**Creating and listing Zoom meetings for a user**

To create a Zoom meeting through the REST API, an app posts to a user-scoped path: `POST /users/{userId}/meetings`, relative to `https://api.zoom.us/v2`. A `GET` on the same path lists meetings, and `GET /users/{userId}/upcoming_meetings` lists upcoming meetings. The Zoom Meetings API reference in the Zoom plugin for Claude, found in anthropics/knowledge-work-plugins, identifies these three operations as `meetingCreate`, `meetings` and `listUpcomingMeeting`, in that order.